**Update Bundle Domain is a partial update**

Update Bundle Domain, a beta Claude Tag endpoint of the Claude API, edits a Bundle's network rule field by field. Its two body parameters, `action` and `match`, are both optional. Whatever the request omits keeps its current value, and that holds for fields nested inside `match` too. One exception applies: a request that changes `action` has to include `ports`, `methods`, and `path_patterns` as well. This body changes only the ports:

```json
{"match": {"ports": [443]}}
```